**How do I check a prompt's token count from the command line?**

*First week with the Claude API. I want to see how big a message is without actually creating it. What's a minimal curl command?*

Send a POST request to the Token Count endpoint, `/v1/messages/count_tokens`, with your messages and a model ID:

```bash
curl https://api.anthropic.com/v1/messages/count_tokens \
    -H 'Content-Type: application/json' \
    -H 'anthropic-version: 2026-10-21' \
    -H "Authorization: Bearer $ANTHROPIC_API_KEY" \
    -d '{"messages": [{"content": "Hello, world", "role": "user"}], "model": "claude-opus-5-5"}'
```

The command reads your API key from the `ANTHROPIC_API_KEY` environment variable and passes it as a bearer token in the `Authorization` header. It sets `anthropic-version` to `2026-10-21` and names the model `claude-opus-5-5`. The reply is a JSON object whose `input_tokens` field holds the count.